Henrik set his morning briefing for 9:00, yet each day it begins a few minutes past the hour. He has checked his system clock and re-entered the time, and the gap is the same every morning.

This is how local scheduled tasks in Claude Code Desktop are designed to behave. Each task gets a small delay of a few minutes after its scheduled time to stagger API traffic. The delay is deterministic, meaning the same task always starts at the same offset, which is why Henrik sees an identical gap daily rather than a random one.

There is nothing to repair. If he wants the briefing ready before a meeting, he can open the task's **Edit** form and pick an earlier time that leaves room for those few minutes. Local scheduled tasks are available in Claude Desktop 1.1.5368 or later.